**`DeletedFile` object (Claude API)**

`DeletedFile` is the object that the Claude API's Delete File endpoint, `DELETE /v1/files/{file_id}`, returns. It has two fields:

- `id`: a string holding the ID of the deleted file.
- `type`: an optional field giving the deleted object type. For file deletion it is always `"file_deleted"`, and that is also its default.

```json
{
  "id": "file_011CNha8iCJcU1wXNR6q4V8w",
  "type": "file_deleted"
}
```